**Troubleshooting: an older Claude artifact won't save data or can't be edited**

**Symptom: nothing is saved between sessions.**
Check the plan and platform first. Storing data in an artifact, the feature behind journals, trackers, and collaborative tools, requires a Pro, Max, Ultra, Team, or Enterprise plan and works on Claude on the web and Claude Desktop. Free accounts don't have it.

**Symptom: the plan is right, but storage operations fail during testing.**
Look at when the artifact was made. One created in a chat before September 16, 2026 is a legacy artifact, and its storage works only once it has been published. Until then, storage operations won't succeed, so the failure may have nothing to do with the code. New artifacts store data without being published.

**Symptom: a published legacy artifact saves text but not a photo.**
Legacy storage accepts text only. Images, files, and binary data aren't accepted, and each legacy artifact is capped at 20 MB.

**Symptom: all the data in a legacy artifact has disappeared.**
Find out whether someone unpublished it. Unpublishing a legacy artifact permanently deletes everything it stored, so avoid unpublishing as a troubleshooting step when the data matters.

**Symptom: an artifact from Claude Cowork runs but can't be changed.**
Anything made in Claude Cowork before August 19, 2026 is a live artifact. These keep working, and being unable to edit them in place is expected behavior.